N26, a bank whose customer experience is 100% digital, also receives physical claim letters, and it uses Claude to process them as they arrive. According to Anthropic's customer story about N26, Claude classifies these incoming documents and then initiates the appropriate actions within the relevant teams. This is one of the deployments N26 has built since it began working with Claude in 2024.